Nobody on the call has to take notes or list action items when Claude is a participant, because Claude writes them. It also creates material as the discussion goes. In Anthropic's example, a person says "Claude, start a doc for this plan," and invited teammates edit the plan while the talk continues. Whiteboards and other artifacts are built live too. These abilities belong to Claude Meetings, in beta as of November 12, 2026.